Third-party licenses and other restrictions, such as related patents and trademarks, must be fully detailed in a submission to Anthropic, PBC when the Contributor is personally aware of them and they are associated with any part of the Contributions. The Contributor represents that this has been done, and also that each Contribution is their own original creation. Submissions on behalf of others are handled under section 7. These representations form section 5 (Original Creation) of the Individual Contributor License Agreement v2.2 for Claude for Legal.